`/ship` is the Claude Code command for a finished change, and it can commit your work before opening a pull request. Claude writes the commit message from the conversation in the current session. If you made the change with Claude, type `/ship` in that same session. Keep in mind that anyone who can see the pull request can read the message.